An open-source maintainer, Yuki, triages bugs with Claude Code. She was used to clicking issue numbers in the conversation, and one day a mention such as `#123` appeared as plain text. She assumed her terminal's link support had broken.

Her terminal was working. Claude Code 2.1.84 (March 26, 2026) changed issue and pull request references to become clickable links only when written as `owner/repo#123`. A bare `#123` was no longer auto-linked from that version on. The difference looks like this, with a made-up repository name:

```text
#123                  not linked
acme/widgets#123      clickable link
```

To get links back, Yuki can ask Claude to write every issue and PR reference in the full form, with the owner, a slash, the repository name and then the number.